Gareth, a wedding photographer, wants help tidying years of client folders, but he is nervous about software acting on his files before he has seen what it intends to do.

Anthropic's Claude product overview describes two controls that apply. The first is permissions control. When a user turns on the permissions settings, Claude shows its plan and waits for approval, and the user can redirect or stop it at any time. The second is access controls. Claude is designed to work in the folders and tools the user allows, and by default it asks before permanently deleting files.

Gareth can therefore turn on the permissions settings, allow only the folders he wants tidied, read the plan and approve it. If the work heads the wrong way, he can redirect Claude or stop it.